**Q: For my exit button in an embedded Zoom meeting I planned to call `endMeeting()` for every attendee. That's how a participant gets out, isn't it?**

No, the method for leaving is `client.leaveMeeting()`. Zoom Meeting SDK Web Component View, the embeddable client created with `ZoomMtgEmbedded.createClient()`, treats leaving and ending as different actions. `client.leaveMeeting()` leaves the meeting, while `client.endMeeting()` ends it, and the Component View skill in the partner-built Zoom plugin (anthropics/knowledge-work-plugins) marks `endMeeting()` as host only. An attendee's exit button should therefore call `leaveMeeting()`.

```javascript
// Leave meeting
client.leaveMeeting();

// End meeting (host only)
client.endMeeting();
```